**Questions and Answers: Tracking What an Investigation Still Lacks**

These answers describe the internal-investigation skill in the employment-legal plugin of Anthropic's claude-for-legal GitHub repository.

**How is missing evidence written down?**
It is recorded as an evidentiary gap. Each gap has a `gap_id`, a `description` of the document or source that should exist but hasn't been found, an `identified_from` field naming the log entry or account that raised it, and a `source_to_obtain` field saying where to get it. Priority is high, medium or low, and status is set to open.

**Does adding material close an item on the sources checklist?**
Not automatically. The checklist lists the interviews and records to gather for the matter. When new data matches an item, Claude is told to ask the attorney whether to mark it complete or in-progress. The skill reserves to the attorney the decision on when a source is adequately covered.

**How does the attorney see what remains?**
A coverage query such as "what do we still need" directs Claude to read sources-checklist.yaml together with the `evidentiary_gaps` in log.yaml. The reply lists open checklist items, logged gaps, and any accounts that refer to sources not yet gathered.

**Can Upjohn documentation be checked on its own?**
Yes. An Upjohn query ("have we documented Upjohn warnings") looks at the checklist item for those warnings, which are to precede interviews, and at log entries tagged as Upjohn documentation. Anything not yet completed is flagged.

**Why trust a statement that no document on a topic was seen?**
The skill says such a statement is meaningful only because every reviewed document is logged. It offers the report issued after each document batch as its response to the "missed needles" worry: the pull criteria that decide what enters the log are documented, the surface ratio is visible, and the full document log is open to the attorney at any time.